**Decision guide: which Compliance API endpoint takes a given file ID**

A chat message returned by Claude Platform's Compliance API can refer to files in two arrays, `files` and `generated_files`. Two endpoint families serve them: the file endpoints under `/v1/compliance/apps/chats/files/*` and the generated-file endpoints under `/v1/compliance/apps/chats/generated-files/*`. Start from where the ID came from.

| Origin of the ID | File endpoints | Generated-file endpoints |
| --- | --- | --- |
| `generated_files`, in `claude_gen_file_...` form | Rejected | Accepted |
| `generated_files`, in `claude_file_...` form | Accepted | Accepted |
| The message's `files` array | Accepted | Use the file endpoints |
| A project file, including `claude_proj_file_...` | Accepted | Use the file endpoints |

**To fetch content or metadata,** send every ID in `generated_files` to the generated-file endpoints. They take both ID forms found in that array, so the client needs no prefix check. IDs from `files` and project file IDs go to the file endpoints.

**To delete a generated file,** look at the prefix. A file identified by `claude_gen_file_...` cannot be deleted on its own. A file with a `claude_file_...` ID has its own deletion steps.

**To interpret a rejection,** read which format the 400 `invalid_request_error` names. The generated-file endpoints report `Invalid claude_gen_file_id format`, and the file endpoints report `Invalid claude_file_id format`. Passing `claude_gen_file_01TbR8wAcCeFhJkLnPqStUvX` to a file endpoint produces the latter.

**If the routing already matches the table** and the error still appears, the ID itself was truncated or altered. Copy it again from the response in which it first appeared.